**Questions and answers on "Designing with Claude: from prompt to production"**

**What kind of event was this?**
It was a session in Anthropic's Code with Claude program, and it has its own page on claude.com with a link labeled "Watch recording."

**What did the session cover?**
The topic was the making of Claude Design. Anthropic invited viewers to "Learn how a small team built a design tool that ships in your brand, from prompt to production."

**How does someone tell Claude Design what to make?**
The input is ordinary language. A user writes a description of the thing they want, and that description is the prompt from which Claude Design works.

**What does the user get back?**
Anthropic's summary of the session makes two claims about the results. One concerns quality: the outputs are described as production-quality. The other concerns appearance: the tool is said to ship work in the user's own brand.

**Who built the tool?**
Anthropic credits a small team with building Claude Design, and that team's work was what the session set out to explain.

**How does the session's title relate to the product?**
The second half of the title names a starting point and an end point. Claude Design begins with a prompt in plain language and, by Anthropic's account, carries the work through to production.